# Design note: deduplicating artifacts by hash instead of by download

**Context.** A DLP (data loss prevention) consumer works through artifact versions using the Claude API compliance endpoints. It wants to recognize content that it has already seen, or content whose hash is on a list that it holds, without pulling the text of every artifact.

**Approach.** The consumer calls `GET /v1/compliance/apps/artifacts/{artifact_version_id}` for each version and decides from the metadata. Two of the returned fields support this, and both are computed over the UTF-8 encoding of the artifact text:

- `md5` is the MD5 digest of the content, written as lowercase hexadecimal. It matches the `content` field that the sibling `/content` endpoint returns, so hashing that field's UTF-8 bytes gives the same value.
- `size_bytes` is a number, the size of the same UTF-8 encoded content in bytes.

**Consequences for the hash list.** Hashes that the consumer computes for itself have to follow the same convention to be comparable: UTF-8 bytes as input and lowercase hex as output. A digest taken over another encoding of the text, or compared as an uppercase string, would not line up with `md5`.

**Linking a match to its origin.** Each metadata response also has `claude_chat_id`, a string identifying the chat that the artifact belongs to. Storing it beside `md5` and `size_bytes` means that a match can be tied to a chat from metadata alone, and a download is needed only for the versions whose text someone wants to read.